**Q: TypeScript and plain JavaScript in one repo. Which Claude Code LSP plugin, and do I need two?**

One plugin is enough: `typescript-lsp` is the Claude Code code intelligence plugin for both TypeScript and JavaScript. It connects Claude Code to a language server so that Claude gets diagnostics and symbol navigation in terminal sessions.

The plugin depends on the `typescript-language-server` binary, so install that first with npm:

```
npm install -g typescript-language-server typescript
```

Check that the binary is on the `PATH` of the shell you start `claude` from, then add the plugin at the Claude Code prompt:

```
/plugin install typescript-lsp@claude-plugins-official
```